**Placing Claude activity under your application's spans**

Picture a document-summarizing service whose traces already show each incoming job and its steps. The team wants the calls to Claude, and any tools run along the way, to show up as part of those same traces in their observability platform. Setting up OpenTelemetry with the Anthropic SDK provides this. Once it is in place, the SDK can emit spans for its requests and for tool uses run by the tool runner, and the team views them nested in the service's own traces.